To keep a copy of a file from a Cowork task in a place of your choosing, open that file's menu in Claude Desktop. For tasks that run on your computer, version 5.11492.0, released on 2026-11-12, put an option there that saves a copy wherever you want it. The option is labeled Download.